**A budgeted agent starts failing from the summary request onward**

An agent reports on each call how much of its task budget is left. Its calls succeed until it asks Claude for a conversation summary, and that request comes back with a 400 error. Later requests that include a summary block would be rejected as well. On-demand compaction, the beta feature behind the `compaction` parameter and the `compaction` block, doesn't accept that leftover figure on either kind of request. The field to drop is `output_config.task_budget.remaining`.